**I've done our books for years and I'm wary of software acting on its own. If I have Claude for Small Business chase invoices, my understanding is that I still sign off before anything goes out. Is that correct?**

Yes. Anthropic's changelog entry for Claude for Small Business states it this way: "You approve before anything sends, posts, or pays." That approval step covers chasing invoices, and it also covers the other example jobs that Anthropic names, which are planning payroll and closing the month. Those three are offered as examples of jobs you can pick after toggling the package on in Claude Cowork and connecting your tools.